**`iss` must equal `issuer_url` exactly**

`iss`, the issuer claim in a JWT, is checked against the `issuer_url` registered for a Workload Identity Federation issuer on Claude Platform. Equality is byte for byte and covers the scheme, the port and any trailing slash. For example, `https://idp.example.com` and `https://idp.example.com/` do not match. A mismatch in a single character fails verification, and the exchange returns a `401` `authentication_error`.